`AnthropicServiceException`, found in `com.anthropic.errors`, is the exception that Java code catches around a Claude API call when it needs to classify the failure. Its `errorType()` method returns an `Optional<ErrorType>`, so the value is unwrapped with `.ifPresent(...)` instead of being read directly. `RATE_LIMIT_ERROR` and `OVERLOADED_ERROR` are two of the values it can hold.

```java
try {
    client.messages().create(params);
} catch (AnthropicServiceException e) {
    e.errorType().ifPresent(type -> System.out.println("Call failed with: " + type));
}
```